Fewer setup steps or wider reach: an EKS team federating into the Claude API chooses between these. If some of its code runs outside pods, for example in a Lambda function, the option that works wherever AWS credentials exist is AWS STS `GetWebIdentityToken`, the recommended path for Workload Identity Federation. When every caller is a pod, the team may take the route with less configuration, accepting that it is pod-only. That route is the Kubernetes projected-token path.